**Users of my HTTP MCP server sometimes see `connection closed before the tool call was answered`. Can Claude Code just retry?**

It can, for tools you've marked as safe to call twice. When a connection closes while a call is still pending, Claude Code can repeat that call one time, on a new connection. This applies to calls to an HTTP server or a claude.ai connector. A pending call that Claude Code doesn't repeat can fail with the message your users are reporting.

As the server's author, mark the eligible tools by setting one of two `annotations` to `true` in each tool's `tools/list` entry: `readOnlyHint` for a tool that changes nothing, or `idempotentHint` for one that can change something but is safe to call again with the same arguments.